**Profile: Kristy Crabtree, global lead of technology for programs at the International Rescue Committee**

Kristy Crabtree had spent 15 years at the International Rescue Committee (IRC), working where humanitarian programs and technology meet, when Anthropic interviewed her. The conversation centered on a Burkina Faso pilot in which Claude turns inconsistent frontline health data into dashboards that work offline.

Her role depends on how the IRC is structured. As she described it, technical units at headquarters drive the global practice areas: malnutrition, immunization, contraception, cash assistance, anticipatory action, early education, infectious disease control, violence prevention, social work and crisis. Her team, Technology for Programs, works with the global practice leads on priority projects that have identified some way for technology to help drive, deliver, measure or scale the program.

Crabtree describes herself as an AI skeptic. She is excited about new technology but starts from caution, and she summed up her approach to any of these tools as "Prove it to me." She does not go in thinking, "This is going to save us all." What convinced her, she said, was seeing the actual impact on the IRC's work for herself.

She also explained why frontline health data felt like the right problem for AI. The IRC wants data to drive its decisions, yet the data is unique to each facility and could change at any moment. By her count, close to 23,000 healthcare facilities in sub-Saharan Africa share the problem. "We want to take action based on data, but the scale of the data problem made that insurmountable until AI was an opportunity," she said.